Settings for calling Claude on Google Vertex AI can come from the environment instead of from constructor options. The two variables involved are `ANTHROPIC_VERTEX_PROJECT_ID` and `CLOUD_ML_REGION`. They are read by the client in Anthropic's TypeScript/JavaScript package `@anthropic-ai/vertex-sdk` when it is created without arguments, as `const client = new AnthropicVertex();`. In addition to reading those variables, a client built with an empty argument list follows the standard `google-auth-library` flow.